Grace, who handles IT purchasing for a small nonprofit, is asked by a colleague for "the Claude that can click through our dashboards in the browser". She has to find out what it is and whether the colleague's account qualifies.

The product is Claude in Chrome, a browser extension that is available to all paid plan users. Because the colleague is on a paid Claude plan, she can use it.

To pull metrics from analytics dashboards, the colleague installs the extension, logs into her analytics tools in Chrome and describes the metrics she needs. Claude navigates the dashboards through her existing browser sessions and compiles a summary ready to paste into a team update, with no API keys or integrations for Grace to configure.